When an app built on the Zoom Team Chat API reports that it "can't list channels", a frequent cause is a missing permission. According to the team-chat skill in the partner-built Zoom plugin, a Claude plugin for building and debugging Zoom integrations published in the anthropics/knowledge-work-plugins repository, many of these problems trace back to one scope (an access permission for the app) that was left out. That scope is `chat_channel:read`.